**Q: We send controlled documents out to customers and suppliers. If Claude for Manufacturing drafts one, will that table of computed figures end up in the copy they receive?**

It is not meant to. The table you mean is the figures block, the code-produced list of each reported figure, its value, what it was computed from, and the filter or query used. Anthropic's Claude for Manufacturing plugin covers its placement in `shared/computed-figures.md`. Where the output is a controlled document going to a customer or supplier, the block stays on the internal side. Where a skill already emits "the structured data behind the report," the figures block is part of that data.